Henrik, a platform lead at a logistics startup, is reviewing the browser tools in the Claude beta Messages API. He wants to know whether settings can be adjusted for one browser action at a time, and which type names his team should look for.

The API defines a config object for individual tools in the `browser` toolset, and each one holds that tool's config overrides. Among them:

- `BetaBrowserMiddleClickConfig` belongs to `middle_click`.
- `BetaBrowserMouseMoveConfig` belongs to `mouse_move`.
- `BetaBrowserNavigateConfig` belongs to `navigate`.
- `BetaBrowserNewTabConfig` belongs to `new_tab`.
- `BetaBrowserReadConsoleConfig` belongs to `read_console`.

These are separate from the input types. For example, `BetaBrowserNavigateInput` is the `input` of a `navigate` call, while `BetaBrowserNavigateConfig` is described as "`navigate`'s config overrides." Henrik's team should pick the config type that carries the name of the tool it wants to adjust.